**Q: Writing a response type for the Bedrock "archive session" call in Claude Managed Agents. What keys are at the top level?**

The example 200 response from the beta Amazon Bedrock endpoint `POST /anthropic/v1/sessions/{session_id}/archive` shows 19 top-level keys on its `BetaManagedAgentsBedrockSession` object:

`id`, `agent`, `archived_at`, `budget`, `created_at`, `created_by`, `environment_id`, `metadata`, `outcome_evaluations`, `resource_arn`, `resources`, `stats`, `status`, `title`, `type`, `updated_at`, `usage`, `working_directory` and `execution_identity`.

In that example, `archived_at`, `budget` and `resource_arn` are `null`. The `outcome_evaluations` and `resources` keys hold arrays, with the first one empty. Objects appear under `agent`, `created_by`, `metadata`, `stats`, `usage` and `execution_identity`, and the remaining keys hold strings. This list reflects one sample response for a Managed Agents session.